**Q: If I tell Claude in the chat to go ahead and book with LetsFG, is the ticket bought right then?**

No, a message in the chat is not enough. With the LetsFG plugin from the Claude marketplace, the booking depends on an e-mail that LetsFG sends you. You press Approve in that one e-mail, and a LetsFG booking agent then buys the ticket or the hotel room in your name and sends you the confirmation. LetsFG states the rule firmly in its listing: "Nothing is booked without your Approve click in an e-mail from LetsFG." The same step applies to flights and to hotels.